A law school outline can be incomplete in two distinct ways: a topic may have no rule at all, or a rule may have no case showing it in action. Anthropic's claude-for-legal law-student plugin labels these separately. A rule lacking its case illustration gets `[NEEDS CASES — rule stated but no illustrating case]`. A topic with no reliable material behind it gets `[GAP — fill from class notes]`, which leaves the student to fill it in, because the skill refuses to make up a rule. Both labels belong to the outline-builder skill.